**Briefing: Who Does What in the `/matter-intake` Conflicts Step**

*Subject.* The `/matter-intake` skill belongs to the litigation-legal plugin in Anthropic's claude-for-legal GitHub repository. It includes a conflicts check whose work is split among the user or firm, the practice profile and the skill.

*The user or firm decides.* According to the skill, whether a conflict exists is the judgment of the user or the firm. The skill's role is limited to ensuring that the check took place and that the record shows it.

*Waivers are written elsewhere.* A `waived` status is treated as rare, and it needs a conflict-waiver rationale. Drafting the waiver falls outside the skill, which notes only three things: that a waiver exists, who signed it and where it is kept.

*The practice profile sets the limits.* The profile is the file `~/.claude/plugins/config/claude-for-legal/litigation-legal/CLAUDE.md`. Its Conflicts clearance section determines whether an intake can continue alongside an unfinished check. When conflicts have the status `not-run`, the option called Path 2 marks them pending, and it is available only if Conflicts clearance declares parallel intake acceptable. The skill then captures who is running the check, the expected return date and the entities being checked.

*Path 1 waits for a result.* Under this option, the intake is paused while the user clears conflicts according to the profile. It resumes when the user returns with `status: cleared`, or with `status: waived` plus a rationale. A third path, a bypass with a documented rationale, requires the user's explicit acknowledgment.